**Prefill: definition and model cutoff**

"Prefill" is the short name for a prefilled response: the developer writes the beginning of the assistant's message, and Claude carries on from that text. On the Claude API, support for doing this in the last assistant turn ends with Claude 4.6 models and Claude Mythos Preview. Starting with those models, a request carrying a prefilled final assistant message gets a 400 error back. Models released earlier still accept the technique.